Half a year of Claude token history is what the product manager of a flashcard generator wants in one CSV file. The developer's draft sends a single request with a start in March and an end in August.

That range is too wide for Claude Platform's beta Usage and Cost Analytics API. One request to `/v1/organizations/analytics/usage` or `/v1/organizations/analytics/cost` spans at most 31 days, so six months should be fetched as a series of requests, for example one per calendar month, and then joined.

The cap tightens at the finest resolution. With `time_bucket_width=1m`, a request spans no more than 24 hours, so a week of per-minute data takes seven requests. Each chunk also needs a `starting_at` on or after 2026-01-01 and within the last 456 days.